An inherited model stays coherent when new periods or new data are built the way the original author built the old ones. Matching the existing patterns and conventions is what Claude does when a user asks it to extend an inherited spreadsheet. Any formula that is new to the file gets a comment from Claude as well, so the additions are explained in the same spreadsheet that contains them.